**A short excerpt from a test transcript**

*I figured the ban only covered full transcripts. A two-line snippet from a held-out case would illustrate a round nicely on my Claude API hillclimb results page. Is that acceptable?*

Length makes no difference. A custom results page, built in addition to `report.html`, never quotes or embeds a transcript, artifact or judge explanation from the test split. It links to the file, and the session that proposes changes does not open that file. Quoting is narrow in general: transcript lines appear on the page only where the round's `change.md`, the file describing its change, already quotes them. To illustrate the round, show the first line of `change.md` and the diff.